**I have an Access Transparency event and its inclusion proof, but nothing says which leaf format was used. How is verification supposed to work blind?**

You try a defined set of candidates. In the transparency log (beta), neither the Activity Feed nor the proof endpoints tell you a leaf's version; only the leaf's own bytes in an entry bundle do, and you don't need them. Look at which optional fields the served event has as strings. Rebuild the entry under each version whose fields include all of them, and under no other version. An event with no optional strings gets rebuilt under every version.

| Served event | Versions to rebuild |
| --- | --- |
| `user_profile_id` is a string | `0x02` only |
| `user_profile_id` omitted or `null` | `0x01` and `0x02` |

The event verifies when the proof matches any one candidate's leaf hash.